A plant manager at a job shop wants one assistant that can help her team price custom orders, write up quality problems, and produce the numbers for the morning meeting. Before she commits, she wants to know who stands behind it.

Claude for Manufacturing is a plugin in Anthropic's anthropics/claude-plugins-official GitHub repository. It has twelve skills for plant work, including quoting make-to-order jobs, writing nonconformances and 8Ds, diagnosing breakdowns, and reporting the morning numbers. She describes what she needs and the matching skill picks it up.

Its support terms matter for her decision. The README labels the plugin a reference implementation that is not actively maintained or monitored and is not accepting contributions. Issues and pull requests may not receive a response, and the project is provided AS IS, without warranty.